A museum's digital team has written a new exhibit-label helper for Claude and wants its nightly job to roll it out without anyone clicking through claude.ai. The developer's draft has three steps: register the add-on, attach its files, then switch it on.

The Plugins API collapses those steps. `POST /v1/organizations/plugins` creates a plugin owned by the organization together with its first version, and that version immediately becomes the served version, meaning the one members receive. The response is the plugin object.

The request needs an Enterprise Admin API key with the `write:plugins` scope, and the uploaded content has to meet the API's upload requirements or it is refused with `400`. Only Claude Enterprise organizations can use the Plugins API. Claude Platform (Claude Console) organizations and organizations with HIPAA readiness enabled cannot.